**Q: New to this. If I connect Supabase to Claude, what tools does it actually have for the database itself, and for figuring out what's going wrong?**

The Supabase connector, listed in the Claude marketplace, includes five database tools. Three of them list things: `list_tables`, `list_extensions`, and `list_migrations`. The other two take action: `apply_migration` applies a database migration, which is a change to the database's structure, and `execute_sql` runs SQL queries on your PostgreSQL database.

The connector also offers `query_logs`, `get_issues`, and `get_advisors`. For troubleshooting, `query_logs` is the tool named for logs, and the listing describes access to real-time logs for debugging.